Whether an environment in the beta Claude API has been archived can be read from one field: null means it has not, and an RFC 3339 timestamp gives the time when it was. That field is `archived_at` on the `BetaEnvironment` object, the resource for cloud and self-hosted environments. Creation time and last-update time are RFC 3339 strings as well, for example `"2026-03-15T10:00:00Z"`, and they appear in `created_at` and `updated_at`.

```json
{"id": "env_011CZkZ9X2dpNyB7HsEFoRfW", "archived_at": null}
```